API access is frequently restricted to a vendor's higher subscription tiers, so the owner's plan is something Claude should check early when examining a vendor API. The other questions are whether rate limits make a daily pull viable, which particular endpoints the job needs, whether writes are supported, and what the changelog suggests about reliability. Password-only authentication deserves a flag, whereas OAuth and tokens raise no concern. SDK docs, tutorials and marketing pages are left unread. This checklist comes from the discovery file of the build-connector skill in Anthropic's Small Business plugin.